**A starting point for life scientists new to AI**

Someone who runs experiments at the bench, analyzes data computationally or does clinical work in the life sciences may want training in AI without having any background in it. Claude Academy offers a beta course written for that group of working scientists, and no AI experience is needed to take it. Its title is AI Fluency for Scientists.